A tutoring agent for graduate biochemistry has reasoned through several turns of a problem with a student when a safety classifier declines the next Claude API request. The app resends it to a different Claude model. The developer expected the second model to pick up the first one's train of thought, and the design depends on that.

The response with `stop_reason` set to `refusal` is a refusal, and resending to another model is fallback. Fallback has a limit that matters here: the fallback model usually can't read the first model's thinking, the earlier reasoning that model produced. The tutor should be built on the assumption that this reasoning won't be available after the switch. The answer also comes from the fallback model, which might be less capable than the one that declined.